**A trace link in place of a report**

Sometimes a thread served by the Claude Cookbook's Slack data analyst bot receives neither a summary nor files, only the message "Session terminated unexpectedly" followed by a link of the form `https://platform.claude.com/sessions/{session_id}`. The link points to the session's trace. This happens when the bot's Python stream loop exits before the code that posts results, which it does on receiving a `session.status_terminated` event from the Claude Managed Agents session.

```python
trace = f"https://platform.claude.com/sessions/{session_id}"
app.client.chat_postMessage(
    channel=channel,
    thread_ts=thread_ts,
    text=f"Session terminated unexpectedly. Trace: {trace}",
)
```